Blast Radius, a Claude Code mod that measures what a risky command would touch, had an independent review before release that found two problems in its measuring step, both fixed. First, a glob-matched file named like a `find` action, for example `-delete`, could be read as an action, so relative paths now go to `find` with `./` in front. Second, a `cd` earlier on the command line was ignored and the wrong folder was measured, so the mod now follows `cd` and `git -C`. After the same review, sizes use `du -k`, which works on macOS as well as Linux.